**Q: I'm a platform engineer. Can Anthropic's pre-built finance agents run hosted as well as on an analyst's desktop, with people still approving the work?**

Yes. Each of the ten roles, such as Pitch builder or Valuation reviewer, can run in two ways. One is as a plugin, an installable package for a specific job, in Claude Cowork and the Microsoft 365 add-ins, for desktop use with a human in the loop. The other is via Claude Managed Agents in the Claude Platform, Anthropic's suite of APIs for building and deploying cloud-hosted agents. Anthropic's guide for the financial industry says that either way analysts stay in the loop, "reviewing, iterating on, and approving the agent's outputs before anything moves downstream."